**If I skip picking a working folder, Brand Voice's enforce-voice command just refuses to run, right?**

No, you can still proceed. In Tribe AI's Brand Voice plugin for Claude Cowork, `/brand-voice:enforce-voice` has Claude pause and give this warning: "You don't have a working folder selected. Without one, I can't load saved guidelines from a previous session, and any guidelines generated in this conversation won't be saved for future sessions either."

Two options follow. You can select a working folder and re-run the command, or you can tell Claude you want to go ahead anyway, in which case the guidelines will only be usable in that session. The cost of going without a folder is persistence: earlier guidelines can't be loaded, and new ones won't carry over.